A key that stays recoverable from a Kubernetes cluster is the risk left behind when a Claude Enterprise MCP tunnel was installed through Helm with a Tunnels API key: Helm's release history Secrets hold it until someone revokes it. For any install made with that key, ask an Owner (Owner or Primary Owner) to revoke it ahead of migrating from the research preview, and repeat the request each time such a key is used later. The Owner goes to **Organization settings > Tunnels**, finds **Tunnels API**, and clicks **Manage keys**.